**Session resumption in Claude Managed Agents (beta)**

Session resumption has no API call of its own. A Claude Managed Agents session persists between interactions, so you continue it the same way you gave it work in the first place: by sending a `user.message` event to its ID. In production, that ID is the one your application stored for the session. With the Python SDK:

```python
client.beta.sessions.events.send(
    session.id,
    events=[
        {
            "type": "user.message",
            "content": [
                {
                    "type": "text",
                    "text": "Now run the tests against the changes you made earlier.",
                },
            ],
        },
    ],
)
```